**What limits a linked app after its cap is removed**

Clicking an app on the Claude Console's Linked platforms page, then **Edit spend cap** and **Remove cap**, doesn't always leave the app unlimited. If the customer has set a fallback amount, the app moves to it, and otherwise no cap applies. That amount isn't split: three uncapped apps under a $100 USD fallback each get the full $100 USD per month. In Linked billing (beta), members with the Admin or Billing role configure this fallback under **Default spend cap**.